**Q: Why did MCP need a "tasks" feature at all? Isn't a normal tool call enough?**

For long-running work, the authors argued that it was not. SEP-1686 (Tasks), a Model Context Protocol proposal created 2025-10-20, reviewed use cases that Amazon had seen internally and with customers, including code migration, test execution, deep research and multi-agent systems. It concluded that a mechanism to actively track tool calls and defer their results was a real requirement for those kinds of MCP deployments in production.

A task wraps a request so that the requester can poll its state and fetch the result later. SEP-1686 is now a historical record of the experimental tasks feature in the `2025-11-25` specification. The draft specification moves tasks into the `io.modelcontextprotocol/tasks` extension (SEP-2663).